**Timeline: the end of the standalone Claude Science app**

Claude Science is Anthropic's product for scientific research. It was offered as a standalone app before being brought into Claude, and Anthropic gave the following dates for the change.

**Earlier in December 2026.** Anthropic told users of the app and their admins how long the standalone app would remain available.

**December 15, 2026.** Anthropic publicly announced that Claude Science was moving out of the standalone app and into Claude on web and desktop, taking its core features along, so that researchers could work with it next to their other Claude projects and tools.

**December 16, 2026.** This was the date until which Anthropic said the standalone app would be available on Pro, Max, Ultra, and Team plans.

**January 8, 2027.** Enterprise plans were given until this later date to use the standalone app.

**After access ends.** Work done in the app is not deleted when a plan's access closes. It is saved on the computer or server where the app is installed, and it is not stored in the user's Claude account. For that reason Anthropic cannot carry it into Claude automatically, and the user has to move it.

**After the move.** Anyone who had connected lab machines or computing clusters to the standalone app needs to set those connections up again.